Running a book review site, Oluwaseun asked Claude for a score and a recap of each review. He never said what scale or length he meant, and he is now piling such rules onto the end of his prompt.

With tool use on the Claude API, each rule can sit beside the field that it governs. The April 2024 Claude Cookbook recipe on JSON extraction (Python, `claude-haiku-5-5`) writes this guidance into each property's `description` string inside the tool's `input_schema`:

```python
"summary": {
    "type": "string",
    "description": "Summary of the article. One or two paragraphs max.",
},
"coherence": {
    "type": "integer",
    "description": "Coherence of the article's key points, 0-100 (inclusive)",
},
```

Example values go in the same spot: the entity tool describes its `type` field as "The entity type (e.g., PERSON, ORGANIZATION, LOCATION)." Oluwaseun can move his ranges, length limits and examples into descriptions in this way.